To print how much every Claude Enterprise member has spent this month against the limit that applies to them, put the Enterprise Admin API key in the `ANTHROPIC_API_KEY` environment variable and loop over the effective limits with the Python SDK. Each row supplies `scope`, `period_to_date_spend` and `amount`, where a null `amount` means unlimited.

```python
client = anthropic.Anthropic()

for effective_limit in client.beta.organization.spend_limits.effective.list(limit=20):
    scope = effective_limit.scope
    if scope.type == "user":
        print(
            scope.user_id,
            effective_limit.period_to_date_spend,
            effective_limit.amount or "unlimited",
        )
```

The rows come from the Spend Limits API's `effective.list` method, found under the SDK's beta namespace.